**Q: What does review-proposals do first, and what happens if nothing is waiting for review?**

In the `commercial-legal` plugin of Anthropic's anthropics/claude-for-legal repository, the `review-proposals` skill tells Claude to start by loading the playbook-monitor agent, the agent that produces playbook update proposals. Claude then runs that agent's Step 5, which is the review and approval flow.

If no proposals file exists, or the file is empty, the skill has Claude give this response and go no further:

```
No pending proposals. Playbook is up to date.
```

A missing file and an empty file are handled the same way: both end the run with that message.